A caterer asks for a month of payment history to see who has paid, and the request is refused as too many requests. The invoice-chase skill in Anthropic's small-business plugin describes this problem. According to the skill, PayPal's MCP connector, the link Claude uses to query PayPal, rate-limits aggressively and returns 429 errors when the requested date window is wide. The most common cause is querying 14–30 days of transactions in a single call.

The fix is to always query with two constraints, which are the default in the workflow. The first is a filter for settled transactions only:

```
transaction_status: S
```

The second is a 7-day window ending today. The caterer's month-long request falls in the range that most commonly causes the error.